A game studio piloted Claude in Slack under one Claude organization and now wants the same workspace under its main one. Nadia, who handles the move, finds her pairing code rejected as already connected to a different organization, because Claude Tag lets a Slack workspace pair with only one Claude organization at a time.

The move takes three steps:

1. Find the Claude organization that holds the pairing.
2. Have an Owner in that organization disconnect the workspace under **Connected workspaces** on their **Slack** page.
3. Send `@Claude connect` again for a fresh code and redeem it in the new organization.

Nadia should warn the teams before step 2. Disconnecting deletes the workspace's Claude data, including its memory, channel configurations, sessions, and the routines set up in its channels. The deletion can't be undone.